`client.organization.plugins.installation_settings.remove(...)` in the Python SDK deletes a group's installation setting from an organization-owned plugin through the Claude Enterprise Plugins API. It requires the `write:plugins` scope.

```python
client = anthropic.Anthropic()

removed_setting = client.organization.plugins.installation_settings.remove(
    "rbac_group_01F3xQqQzXyWvUtSrQpOnMlK",
    plugin_id="plugin_01Hq3vX8kZcN2mB7pR4tY9wL",
)
print(f"plugin_id: {removed_setting.plugin_id}")
```

The response has the type `plugin_installation_setting_deleted`. It carries no `id` and is identified by `plugin_id` plus `target`. When the organization-wide setting is the one removed, `target` is `{"type": "organization"}`.